The MCP connector, Agent Skills, and programmatic tool calling make up the agent infrastructure that Claude Models on Google Cloud (Google managed) doesn't support. Claude Managed Agents is unsupported on this Google-operated offering too. Among server-side tools, three are excluded: code execution, web fetch, and advisor. Tool use in general is supported there, including the bash, browser use, computer use, memory, text editor, and web search tools.